A dashboard that counts how many post-refusal retries got the lower price needs one value from each Claude retry response. Look inside `usage` for this nested shape:

```json
"fallback_credit": { "status": { "type": "redeemed" } }
```

Count the retry as credited when the innermost `type` equals `redeemed`. The value is two objects deep, so the full path is `usage.fallback_credit.status.type`. It reports on fallback credit, the Messages API beta (header `fallback-credit-2026-07-01`) that reduces the cost of resending a refused request to another model.